**I left out the bucket parameter expecting daily numbers like always, but the Usage and Cost Analytics API returned one total for the whole week. Bug?**

It's a changed default. The legacy Usage and Cost API had `bucket_width`, which fell back to `1d`. The Usage and Cost Analytics API, currently in beta, names the parameter `time_bucket_width` and gives it no default. Leave it off and each row totals the full date range. To get daily rows again, send:

```
time_bucket_width=1d
```

Setting it also makes `ending_at` required.

The cost side gained flexibility in the move: `GET /v1/organizations/analytics/cost` accepts every filter, and it takes `1m` (per-minute) and `1h` (hourly) buckets as well as daily ones.